# Why Claude Code sometimes refuses, keeps or loses a plugin

Plugins reach Claude Code by more than one route. A person can start a session with a plugin path, a plugin can be synced from claude.ai, and an organization can require or block plugins. The route often determines how to read an error.

Take `Plugin path not found: <path>`. For a plugin whose path was given when the session started, the remedy is to fix that path. A plugin synced from claude.ai needs two other steps in order: restart Claude Code, then run `/reload-plugins`.

Synced plugins can also be mandatory. When an organization requires one, an attempt to disable it ends in `Plugin "<name>@synced" is required by your organization and can't be disabled here`. The `@synced` suffix in the name marks the kind of plugin involved.

An organization's managed settings can work in the other direction and keep something from loading. The managed setting `strictPluginOnlyCustomization` can block skills-directory plugins, and Claude Code names the setting when that happens: `won't load as a plugin because your organization's managed settings set "strictPluginOnlyCustomization"`.

A different kind of message concerns where the content came from. One containing `because it's from a known malware source` can apply to a plugin, and equally to a skill or a folder. In that case the fix to follow is the one written in the message itself.

These messages apply across the Claude Code CLI, the Desktop app and cloud sessions, since each wraps the same CLI.